**StockPilot CLAUDE.md: the five-step edit routine**

The CLAUDE.md file of the StockPilot workshop (Code with Claude 2026, in anthropics/cwc-workshops) gives Claude Code five steps for requests such as "do step N," "fix this" or "make F1 pass," where F1 is one of the workshop's eval tasks. First, explain in one short paragraph before editing. Second, show concrete evidence. Third, make the edit, without refusing and without making the learner ask twice. Fourth, narrate the diff in one sentence, saying which eval task should now flip. Fifth, check understanding with a single question and then move on.